**Wrike plugin for Claude: how many tools, and what do they cover?**

The Wrike plugin's listing in the Claude marketplace names 24 tools. They span these areas of a Wrike workspace, with one example for each:

- Items: `search_items`
- Comments: `create_item_comment`
- Users: `get_users`
- The inbox: `get_my_inbox`
- Approvals: `get_approvals`
- Workflows: `search_workflows`
- Custom item types and fields: `search_customitemtypes`
- Spaces: `search_spaces`
- Attachments: `add_attachments_to_item`
- Blueprints: `search_blueprints`
- Request forms: `submit_requestform`

Some of the 24 look things up, with names that begin with `get_` or `search_`. The others act on the workspace, and their names begin with `create_`, `update_`, `add_`, `prefill_` or `submit_`.